**Someone attached an audio file. What lands in the prompt frame?**

You get an `attachment` block describing it, never the recording's raw bytes. The prompt frame is the request that Inference hooks (Claude Enterprise only) send your AI security server before inference starts. Its `attachment` blocks have four fields besides `type`: `file_name`, the original file name or path; `media_type`; `size_bytes`, the size of the original file; and `text`. That last field holds text content when it is available, which can be an audio transcript, extracted document text, or link metadata. Any of the four can be `null` when the value isn't known.